**I'm a solo developer without a Team plan. I heard Claude code reviews are only for companies. Am I locked out?**

You aren't. The Team or Enterprise requirement applies to Code Review, the feature that reviews GitHub pull requests on Anthropic infrastructure. Claude Code also has a command that anyone on any plan can use. On the branch that you want reviewed, run this in your session:

```
/code-review
```

The review starts because you ran the command, and it takes place inside your own Claude Code session. The similar names cause the mix-up: `/code-review` is the in-session command open to every plan, and Code Review is the organization-level GitHub feature.